Section's first notable experiment with Claude took place in August 2023, as CEO Greg Shove and COO Taylor Malmsheimer prepared for a board meeting. They uploaded their board materials to several AI platforms and asked each to role-play as a board member, supplying potential questions and feedback. After the meeting they compared their notes with Claude's predictions. In Anthropic's case study, which does not name the Claude model version, Malmsheimer said, "Claude identified 92% of the feedback the board brought up."